An entry in `model_breakdown`, within a Claude Code Analytics API record, describes one Claude model that was used. `model` holds the Claude model identifier. `tokens` holds four counts for that model: `input`, `output`, and the cache-related `cache_read` and `cache_creation`. `estimated_cost` holds the model's estimated cost, with the amount in US cents:

```json
{
  "model": "claude-opus-5-6",
  "tokens": {
    "input": 100000,
    "output": 35000,
    "cache_read": 10000,
    "cache_creation": 5000
  },
  "estimated_cost": {
    "currency": "USD",
    "amount": 113
  }
}
```